**Attaching files to a web page's file field with the Claude API browser toolset**

Putting one or more files into a page's file-input element takes two things in the Claude API's beta browser toolset. The element has to be named by an element reference such as `ref_7`, and the files have to be given through `paths`, `document_ids`, or both; leaving out both is not allowed. These arguments form a `BetaBrowserFileUploadInput`, carried in a `BetaBrowserFileUploadToolUseBlock` for the action called `file_upload`.

```json
{
  "target": { "type": "ref", "ref": "ref_7" },
  "document_ids": ["example_document"]
}
```